How deep does the loop run, and how large are the results it carries forward? Those two questions decide whether a Claude API agent needs any mechanism for clearing, summarizing, pruning or delegating its history. If the loop is short, such mechanisms never fire and are nothing but overhead. If it is deep and its tool results are bulky and keep accumulating, the agent-loop hygiene levers apply: context editing, compaction, client-side pruning and subagents.